**Decision guide: asking, acting or automating with the Cora plugin**

The Claude Marketplace listing for Cora presents a plugin that puts a company's whole customer operation inside Claude. It names three broad uses: querying all customer data, preparing for every meeting, and running agents that do the work. Which capability to reach for depends on what the job requires.

**If the job is to find something out or get ready for a meeting,** query the customer data through Claude. This covers the first two of the three uses.

**If the job is to change a record or contact someone,** use Cora's actions. The plugin does more than retrieve information: a user can update the CRM (customer relationship management system), send email, send Slack messages and assign tasks.

**If the job should happen without a person carrying it out each time,** automate it. Users can build Cora agents and put them on a schedule. According to the listing, these agents watch for signals and then run the work on their own.

**If the question is which tools the plugin provides,** the answer is a set of six. Their exact names are `whoami`, `search_tools`, `call_tool`, `list_custom_skills`, `load_custom_skill` and `activate_skill`.

Cora's listing orders these capabilities as a progression. It describes questions and generated documents first, then actions such as CRM updates and task assignment, and it introduces scheduled agents last with the words "Then automate it."